**Q: Apart from the mismatch classes, what else should I expect to find in the data quality report from Claude for Manufacturing's `data-consolidate` skill?**

It carries each source's freshness and coverage window, row counts in versus joined per entity, and every normalization rule applied with what it touched. Every integrity flag raised appears by name and count with example rows, and each finding gets one line on what it means for the plant. The reconciled figures block gives every count with the filter that produced it. Where routings or actuals were read, the report also lists time-unit flags with both units named, work centers with no cell, and each `probable_standard` row (actual hours that appear to be the ERP's posted standard) with its arithmetic, or it names the routing tab as missing.